A tutoring agency keeps a spreadsheet of purchased Claude Enterprise (claude.ai) seats and wants its script to mark one as free whenever a tutor leaves. The developer needs to know what success looks like.

The Admin API call is `DELETE /v1/organizations/users/{user_id}`, made with a `write:members` key. In Python it is `client.organization.users.remove("user_01AbCdEfGhIjKlMnOpQrSt")`. A successful removal answers:

```json
{
  "type": "user_deleted",
  "id": "user_01AbCdEfGhIjKlMnOpQrSt"
}
```

Any purchased seat that the tutor occupied returns to the organization's pool, so the script can update its count on that response.

Two cases need separate handling. If the identity provider manages membership (SCIM), the removal returns 400 and the person can be removed only in the identity provider. Members with an administrative role (`owner`, `membership_admin` or `primary_owner`) can't be removed through this endpoint.